**Our app has a dropdown where users pick their Claude model. Should we attach an advisor behind it?**

*We just forward the request to whatever they choose.*

Probably not. The advisor tool (beta) lets a lower-cost executor model consult a stronger advisor model for a plan, and a pure pass-through model picker is a weaker fit for it, because your users already choose their own cost and quality tradeoff.

Two other workloads also gain less:

* **Single-turn Q&A.** There is nothing to plan.
* **Work in which every turn genuinely requires the advisor model's full capability.** The pattern depends on most turns being mechanical, and such work doesn't look like that.

The stronger fit is a long-horizon agentic workload, such as a coding agent, where a good plan guides many routine steps.